**Q: Top-level layout of the Brand Voice plugin?**

Tribe AI's Brand Voice plugin for Claude Cowork has its plugin manifest at `.claude-plugin/plugin.json`. Next to that sit a `.mcp.json` file, which defines 7 MCP server connections (the plugin's connectors to outside platforms), and a `README.md`. Four directories hold the rest:

```
├── .claude-plugin/
│   └── plugin.json
├── .mcp.json
├── README.md
├── agents/
├── commands/
├── settings/
└── skills/
```

The `agents/` directory holds the agent definitions, `commands/` holds the slash commands, `settings/` holds the per-project settings template, and `skills/` holds the skills with their reference files.